**A page that opens without its live data**

Saying no to connector access doesn't lock anyone out of a dashboard published from Claude Code. The page still renders, and only the sections fed by MCP connectors are missing. Lacking one of the connectors the page relies on has the same result. The approval step behind this is claude.ai's permission ask, which every viewer of a connector-backed artifact gets ahead of the page's first connector call. Artifacts are Claude Code's interactive pages on claude.ai, and they can call connectors on Pro, Max, Ultra, Team, and Enterprise plans (v2.1.209 or later).